When a Claude API request made through the `ant` CLI comes back with an error, look for the details on stderr, because the whole report is sent there. It has two parts in a fixed order: first the method, URL and response status (for example `GET`, the request URL and `404 Not Found`), then the body of the response. The command finishes with exit code 1, which a script can test.